`claude doctor`, run on a given machine, shows whether your organization's Remote Control setting reached it. Its `Organization policy` line says where Claude Code loaded the policy from, or why the policy didn't load. This check requires Claude Code v2.1.261 or later. Inside a running session, `/status` shows the same line when the policy didn't load.

```bash
claude doctor
```